Farah administers Claude Code for a team that reaches Claude through Amazon Bedrock. A developer asks whether repeating prompts with self-adjusting timing will work in their setup, and Farah needs to know which version to roll out.

Two `/loop` capabilities are involved: dynamically chosen intervals, where Claude picks the delay because no interval was given, and the built-in maintenance prompt, which runs when no prompt is supplied and no `loop.md` exists. Both work on every provider, and both work with feature-flag fetching turned off.

A version condition applies in some environments. On Amazon Bedrock, Claude Platform on AWS, Google Cloud's Agent Platform, and Microsoft Foundry, or whenever feature-flag fetching is turned off, both capabilities require Claude Code v2.1.248 or later. Since Farah's team uses Amazon Bedrock, she should make sure everyone runs at least v2.1.248.